**My Go worker panics on any error from `runner.All()`, and it crashed with `ErrSessionTerminated` on a Claude Managed Agents session. Is something broken?**

That one error shouldn't trigger your panic. When you range over the session tool runner (the object from `client.Beta.Sessions.Events.NewToolRunner` that executes allowed custom tool calls), let `anthropic.ErrSessionTerminated` pass and treat every other non-nil error as a real failure. Test for it with `errors.Is`:

```go
for _, err := range runner.All() {
    if err != nil && !errors.Is(err, anthropic.ErrSessionTerminated) {
        panic(err)
    }
}
```

Avoid overcorrecting by discarding `err` altogether. Only the terminated-session error is exempt, and anything else still reaches the failure branch, where you can replace `panic` with your own error handling.